**Why Cowork can be missing after a personal install on Windows**

Someone who installs Claude on a Windows PC without admin access ends up with the app but without Claude Cowork on desktop. The complete feature set depends on installing with elevated rights, which is why a Windows UAC (User Account Control) prompt appears during setup. For an individual install of Claude Desktop for Windows, administrator privileges decide whether Cowork is included.